Two kinds of barrier appear in the "Finishing work" text that Anthropic suggests adding to a Claude Fable 5.2 system prompt to curb early stopping. Ordinary obstacles, including errors, timeouts and failing tools, are for the model to diagnose and get past. Deliberate blockers are different: a file marked not to be touched, access withheld on purpose, or a safety guardrail should be left in place, described plainly to the user, and avoided by seeking another safe route to completion. Anthropic offers the wording as a first draft that each developer tailors to their own use case.